A computational chemist keeps his tools in Ubuntu running inside his Windows PC, and he wants Claude to run code in that Linux environment.

Claude Science (beta, paid Claude plans) can connect Windows Subsystem for Linux (WSL) as your own compute. He runs the **Add compute** command in the Ubuntu terminal and then leaves that terminal open.

If the connection doesn't work that way, he can connect over SSH instead. For smaller jobs there's another choice: the virtual machine on his PC, where Claude Science can run code on his own computer.

So the order to try is the **Add compute** command in an Ubuntu terminal that stays open, then SSH, with the PC's virtual machine available for lighter work.